**`evaluation_results_detailed.csv`**

`evaluation/csvs/evaluation_results_detailed.csv` is where the Claude Cookbook guide "Retrieval augmented generation" (July 2, 2024) stores its baseline evaluation one question per row. The Python code builds a pandas DataFrame with five columns, covering the question, its retrieval precision, recall and reciprocal rank, and whether the final answer was judged correct, then writes it without the index.

```python
df = pd.DataFrame(
    {
        "question": [item["question"] for item in eval_data],
        "retrieval_precision": precisions,
        "retrieval_recall": recalls,
        "retrieval_mrr": mrrs,
        "e2e_correct": e2e_results,
    }
)
df.to_csv("evaluation/csvs/evaluation_results_detailed.csv", index=False)
```